**Q: On the last turn of my agent I want Claude Sonnet 5.5 to write a summary and touch no tools. I heard `tool_choice` is broken on that model, so am I stuck?**

You can do this. In the Claude API, set `tool_choice` to the value that bars Claude from using tools:

```json
{"type": "none"}
```

What you heard covers only forced tool use. Claude Sonnet 5.5 returns a 400 for `{"type": "any"}` and `{"type": "tool", "name": "..."}`, as do Claude Sonnet 5.6, Claude Opus 5.5 and 5.6, Claude Fable 5.1 and 5.2, and Claude Mythos 5.1 and 5.2. That restriction leaves `none` and `auto` untouched, so both work on all of those models. Use `auto`, where Claude decides, for the earlier turns.